**Q: I've never generated slides through the Claude API. Do I describe the deck in a sentence, or go into more detail?**

The Claude Cookbook notebook "Claude Skills for financial applications" (October 15, 2025, Anthropic Python SDK 2.0.0 or later) goes into detail. Its prompt for the `pptx` (PowerPoint) Skill states the slide count, then spells out each slide's title, subtitle, metrics, bullets and chart type, and finishes with a design note. An excerpt:

```text
Create a 3-slide quarterly metrics summary presentation:
Slide 1:
- Title: "Q4 2024 Metrics Summary"
- Subtitle: "Automated Reporting Pipeline Demo"
```

Slide 2 lists Q4 metrics and asks for a simple bar chart comparing Q3 and Q4 revenue. Slide 3 asks for a revenue line chart and key insight bullets. The last line is "Clean, data-focused design."